**`disabled` thinking on Claude Opus 5 and the effort it allows**

The `disabled` type of the `thinking` parameter stops Claude Opus 5 from thinking, which it otherwise does by default. The Messages API accepts it only when effort, set through `output_config.effort`, is `high` or lower:

```json
"thinking": {"type": "disabled"},
"output_config": {"effort": "high"}
```

Replacing `high` with `xhigh` or `max` in this fragment makes the request fail with a 400.